# Glossary: terms for working with the Anthropic CLI

**`ant`.** Anthropic's command-line tool for Claude Platform. Each Claude API resource is available as a shell subcommand. Where a `curl` call needs JSON typed by hand, `ant` assembles the request body from typed flags or from YAML supplied on stdin.

**`beta:` prefix.** A prefix on `ant` subcommands, as in `ant beta:worker`. Using it adds the appropriate `anthropic-beta` header, so the caller does not set that header.

**`@path`.** Notation that inlines a file's contents. It works in two places: a body read from stdin and a structured flag value.

**`--transform`.** An `ant` flag that takes a GJSON path and extracts the matching fields from a response, which removes the need for `jq`.

**Control plane.** The resources best managed with `ant`: agents, environments, skills, vaults and files.

**Data plane.** The resources best driven from an Anthropic SDK in application code: sessions and events. The two planes describe where a call is placed. They do not describe different capabilities, because the CLI and the SDKs talk to one and the same API.

**`agents/`, `environments/`, `claude-lock.json`.** The repository locations associated with control-plane work. Agents and environments are relatively static, so they are stored as files there alongside `claude-lock.json`.

**`ant apply`.** The command that syncs agent and environment files from the repository. A developer can run it by hand or a CI job can run it. Afterward the resources are inspected and debugged from a terminal.